**I often step away while Claude Code is working, and then it sits waiting for me to allow a tool. Can I answer those prompts from somewhere else?**

You can, through a channel that relays permission prompts. A channel is an MCP server that pushes outside events, such as chat messages, into a Claude Code session. One that has a trusted sender path can opt in to permission relay, which forwards tool approval prompts to the remote channel so you can approve or deny Claude's tool use from there.

Two conditions apply. Relay is opt-in, so a channel doesn't forward prompts unless it is built to, and it is meant for channels whose sender path is trusted. Channels are in research preview, and Team and Enterprise organizations need to enable them explicitly.